To keep zero data retention (ZDR) away from customers who don't qualify, finish setting up their separate workspace with 30-day retention first, and only then send their requests to the covered Claude models. The reason is how far access extends: once it is on, it reaches all workspaces without 30-day retention in the organization that serves your customers, even the Default Workspace. For an organization with Legacy ZDR, what grants that access is accepting the Platform Zero Data Retention terms in the Verification Portal.